A single Linux box in a print shop's back office runs the job-queue tools, and its developer has new signing files ready to copy over the old ones. Copying first would remove the way back.

The shop's Claude Enterprise MCP tunnel runs on Docker Compose with a supplied certificate authority (CA), whose files live in `data/own-ca/`. Only before the first run, print the old certificate with `sudo cat data/own-ca/ca.crt` and store it in your secrets manager with the old `ca.key`. Keep both until the old CA is revoked, because going back needs them.

Once an Owner has added the new CA to the tunnel, run this from the deployment directory, on the first host if you added hosts:

```bash
sudo install -m 0400 -o 65532 -g 65532 /path/to/ca.crt /path/to/ca.key data/own-ca/ &&
  docker compose run --rm -T setup
```

`/path/to` is the directory that holds the new CA. The command overwrites the old files, then runs setup.